**Did Anthropic cut down how many times Claude.ai does the startup handshake with MCP servers?**

A draft announcement says it did. The draft sits in Anthropic's claude-ai-mcp GitHub repository, the communication hub for MCP (Model Context Protocol) integration in Claude.ai, and is titled "Reduced MCP session initialization overhead". Its summary reads: "We've reduced the number of initialization handshakes when connecting to MCP servers." An initialization handshake is the exchange that sets up a session between Claude.ai and an MCP server. The document's status is "Draft - needs comms review", so treat the statement as Anthropic's draft wording that had yet to pass communications review. It gives no figure for the number of handshakes before or after the change.